If `/list-agents` works in Claude Code but your cloud session or the session on your other computer is absent, look at how each side is connected. For a cloud session, the one you are typing in has to hold the connection at that moment. For a session on a second machine, both ends need it: the remote session runs with it and your current session is connected too. The connection that cross-session messaging depends on here is Remote Control.